A customer has written to ask what happened to a delayed package, and Lucía, a support agent at a board game publisher, wants to trace its history. Her company ships with ShipBob, and she is checking which lookups Claude would have for a case like this.

The ShipBob connector for Claude, which gives Claude live access to a merchant's orders and shipments, lists six order tools:

```
orders-get-shipping-method
orders-get-store-order-json-by-orderid
orders-get-logs-by-orderid-shipmentid
orders-get-logs-by-shipmentid
orders-get-timeline-by-orderid-shipmentid
orders-get-timeline-by-shipmentid
```

Four of them suit Lucía's question by name. Logs and timelines each come in two forms: one ending in `-by-orderid-shipmentid`, which names both an order ID and a shipment ID, and one ending in `-by-shipmentid`, which names the shipment ID alone. The remaining two are `orders-get-shipping-method` and `orders-get-store-order-json-by-orderid`. ShipBob's listing in the Claude marketplace includes investigating orders in exception among the connector's uses.